The Activity Feed and the effective organization settings endpoint of Anthropic's Compliance API divide the work of tracking an organization's settings. `GET /v1/compliance/organizations/{org_uuid}/settings` gives the resolved state at the moment of the request and keeps no snapshot. The Activity Feed records events, which is where you audit who changed what and when. Its coverage has a limit: changes to most of these settings surface as events, not all of them. Current results for Anthropic's recommended security controls are a separate subject, Security posture in the Compliance API.